**Reading a page with `read_page` in the Claude Messages API**

The browser toolset in the Claude Messages API includes a tool named `read_page`, whose input type is `BrowserReadPageInput`. It returns a structured accessibility tree of the page. Elements in the tree carry references such as [ref_7], and those references can be used as targets on later actions.

Four inputs shape the result. All of them are optional, and each may be null.

- `depth` is a number that sets the maximum tree depth. The default is 15, and the lowest accepted value is 1.
- `filter`, of type `BrowserReadPageFilter`, chooses which elements appear. Its two values are `"all"` and `"interactive"`.
- `ref` is the element reference from which to read a subtree. Leaving it out reads from the page root.
- `tab_id` names the tab to act on, and the active tab is used when it is omitted.

The filter has three behaviors even though it has two values. With no filter, the tree holds every visible element. The value `"interactive"` limits it to interactive elements only. The value `"all"` is the widest setting, since it additionally includes elements that lie outside the viewport.

Output from `read_page` is capped at 50,000 characters. When a read exceeds that cap, there are two ways to narrow it: pass a `ref` so that only the subtree rooted at that element is returned, or pass a smaller `depth`.